**Q: Finished writing `client.py` from the Python MCP tutorial. How do I run it?**

Pass it the command that starts your Model Context Protocol (MCP) server. The first line below is for a Python server and the second is for a Node.js server:

```bash
uv run client.py uv --directory /path/to/server run server.py # Python server
uv run client.py node /path/to/build/index.js # Node.js server
```

Three things then happen in order. The client starts the server and connects to it, lists the available tools, and opens an interactive chat session. In that session you can enter queries, see tool executions and read Claude's responses. The chat needs `ANTHROPIC_API_KEY` to be set; without it, the client stops after connecting and listing the tools.